The environment key is the single credential of the self-hosted Docker demo in Anthropic's claude-quickstarts repository. The poller claims work with it, and `on-work.sh` passes it into each container, where `ant beta:worker run` uses it for the session's event stream, the lease heartbeat and the skills download. An agent runs arbitrary bash and can read its container's environment, so the key is visible to it. The containers therefore limit the blast radius for the host but do not isolate sessions from each other. The `docker-memory/` variant shows a per-session token split that does isolate them, and what that costs.